**How to implement the Claude text editor tool in Python, in four steps**

The text editor tool gives Claude the `view`, `str_replace`, `create` and `insert` commands for working with files through the Messages API. For Claude 4 and later models, declare it with the type `text_editor_20250728` and the name `str_replace_based_edit_tool`. Your code runs the commands, and building that code takes four steps.

1. **Write file helpers.** Create functions that read, write and modify files. Consider adding backup functionality here so that you can recover from mistakes.

2. **Write a handler.** It receives one tool call and branches on the command type:

```python
def handle_editor_tool(tool_call):
    input_params = tool_call.input
    command = input_params.get("command", "")
    file_path = input_params.get("path", "")

    match command:
        case "view":
            pass  # Read and return file contents
        case "str_replace":
            pass  # Replace text in file
        case "create":
            pass  # Create new file
        case "insert":
            pass  # Insert text at location
```

3. **Add security measures.** The tool reaches your local filesystem. Validate paths so that directory traversal is prevented, check permissions, take backups before changes and handle errors gracefully.

4. **Process Claude's responses.** Go through the content blocks of the `response` returned by `client.messages.create`, run the handler on each `tool_use` block, and wrap the output in a `tool_result` that points back at the block's `id`:

```python
for content in response.content:
    if content.type == "tool_use":
        result = handle_editor_tool(content)
        tool_result = {
            "type": "tool_result",
            "tool_use_id": content.id,
            "content": result,
        }
```

Fill each `pass` in step 2 with a call to the matching helper from step 1, and return its output so that `result` has something to send back to Claude.